A seller who asks Claude to "write an email to [name]" or "add them to a sequence" is making the kind of request meant to call up one particular skill. The same goes for "draft outreach to [person]", "compose a message for [contact]", "enroll [person] in [sequence]" and "send this". That skill turns Common Room signal data into personalized messages and handles sequence enrollment once the seller wants to send. Its name is compose-outreach, and it belongs to the Common Room plugin, a partner-built plugin in the anthropics/knowledge-work-plugins GitHub repository.